An admin at a marketing-copy platform is about to accept Anthropic's zero data retention (ZDR) terms to get paperwork out of the way. The engineers still route all customers through the Default Workspace, which doesn't have 30-day retention, and plan to split traffic next month.

That order causes a problem when a vendor's customers ("end customers") apply to Anthropic for ZDR. On Claude Platform, accepting the Platform Zero Data Retention terms turns on ZDR access to the models they cover in every workspace without 30-day retention, including the Default Workspace. End customers who aren't approved would get ZDR there.

The engineers should first set up a ZDR workspace for approved end customers and a 30-day retention workspace for all others, and the admin accepts afterward. The exception is a vendor that uses only a model for which Anthropic gave a later date.